**Which files and resources outlive a Managed Agents session**

A report that an agent wrote during a Claude Managed Agents session disappears for good, along with the session's filesystem, when the session is deleted, because session-produced files belong to that session. An input file that the developer uploaded through the Files API remains. The agent, environment, skills, vaults and memory stores remain too, since each is an independent resource. In the Python SDK for this beta feature, the call with these effects is `client.beta.sessions.delete(session.id)`.